Tomás, a designer turned front-end developer, is laying out a virtual classroom in a Zoom app. He wants one student's video to fill half the view and another to sit at a fixed offset, and he is unsure which units to pass.

In the Zoom Apps SDK Layers API, all position and size parameters use a type called `PixelValue`, which accepts three formats:

```typescript
type PixelValue = `${string}px` | `${string}%` | number;
```

A string such as `"100px"` means CSS reference pixels. A string such as `"50%"` means a percentage of the container or view. A plain number such as `1280` means raw physical pixels.

The format decides the unit, so `"100px"` and `100` are measured differently. For the half-view student, Tomás passes `width: "50%"` to `drawParticipant`, the method that positions a video feed. For the fixed offset in CSS pixels, he passes `x: "100px"`.